**Capping spend per workspace from code, with only a Console admin credential?**

*A friend at another company does this with their normal admin credential. I thought it took a claude.ai scoped key.*

Both can be true. The spend limit endpoints (`.spend_limits` under `client.beta.organization` in current Anthropic SDK releases) are among the endpoints for Claude Enterprise organizations, which call them with a scoped key that the primary owner creates in claude.ai.

Separately, an early-access preview lets some Claude Console organizations use their admin credential instead. With it they can set, read, list and delete spend limits on their organization and on their workspaces. Your friend's organization may be one of those. The preview reaches only some Console organizations, so confirm that yours is included before building on it.